**Getting a secret into outbound requests from a Managed Agents session**

Some secrets have nothing to do with MCP and simply need to appear in outgoing requests. Claude Managed Agents, a beta feature, handles this by substituting the secret into the outbound request at egress. The credential kind with this behavior is named `environment_variable`. Like MCP credentials, it is kept in a vault, the Anthropic-managed credential store that a session receives through `vault_ids`.